An antibody scientist reviewing a miniprotein dossier asks why whole antibody chains are missing from the comparison ranges. The Binder Gauntlet back-tests (`binder-gauntlet/backtests.md` in anthropics/life-sciences) left them out on purpose. Proteins that are not size-matched were excluded from every reference range in the developability panel, although a reviewer may want them as context.

Three kinds were excluded. The first is the full heavy and light chains of atezolizumab and durvalumab, which appear in the panel only as Fv (variable region) constructs. The second is the full 340-residue taldefgrobep alfa chain, half of which is an antibody constant region; only its adnectin domain is included. The third is obligate-oligomer subunits such as designed nanoparticle components, whose free surface is an assembly interface. The scientist can consult these proteins separately, knowing that no published range includes them.